**If we hook QuickBooks up to Claude, could my staff suddenly see numbers they're locked out of today? And does Anthropic train on our chats?**

Lina Ochman, Anthropic's Head of U.S. SMB, answered both questions for small business owners in her September 10, 2026 article on the Claude SMB Tour workshops. Existing permissions carry over: an employee who can't see something in QuickBooks today can't see it through Claude. On training, she wrote that you control whether your conversations are used to improve Claude, and that on Team and Enterprise plans Anthropic does not train on them by default. She added that Anthropic builds strong security and safeguards into its product and its models.